No cleanup step is needed for stale copies of a reminder that an agent loop repeats every turn, provided the Claude API has cleared them. Such copies are invisible to the model and add nothing to the input token count, although they are still present in `messages`. The client should leave them exactly as they were written. This applies to system entries marked `clear_at: "next_user_message"`, the beta feature named turn-scoped system messages, which requires the header `mid-conversation-system-clear-at-2026-08-21`.